The bucket's key and the customer-managed key (CMEK) are two separate keys in a Claude Console workspace that combines customer-owned storage with CMEK. The bucket's key is created along with your bucket and encrypts that bucket. The customer-managed key is created in your key management service, encrypts your data, and is the one you attach to the workspace. Don't use one key for both jobs.